`tool_results` is the list that a Claude API manual tool loop in Python sends back after processing tool calls. It holds one `tool_result`, success or error, for every `tool_use` block, each with `tool_use_id` equal to `block.id`. The loop appends the assistant turn to `messages` first and then a single user turn carrying the whole list.

```python
messages.append({"role": "assistant", "content": response.content})
messages.append({"role": "user", "content": tool_results})
```